**The secret is already in a Managed Agents vault as an environment variable credential. Done, or is there more to tighten?**

Two settings remain, and both are configured on each environment variable credential in Claude Managed Agents (beta).

The first is `injection_location`, whose recommended value is request headers only. Java and PHP spell it `injectionLocation`; C# and Go spell it `InjectionLocation`.

The second is the credential's own `networking` (`Networking` in C# and Go). Make it `limited` and include only the hosts that the key is for. If the key belongs to a shipping provider's API, that provider's host is what goes on the list, and hosts used by the agent's other keys stay off it.

Environment variable credentials are not available with self-hosted sandboxes.